# Decision Guide: Planning a Zoom Cobrowse Integration

These questions help in planning web work with the Zoom Cobrowse SDK. The answers follow the zoom-cobrowse-sdk skill, found in the partner-built Zoom plugin within Anthropic's knowledge-work-plugins GitHub repository.

**Is this the right moment for the skill?** It is a reference skill, intended for the stage after routing to a collaborative-support workflow. It fits when the task is to implement browser co-browsing, annotation tools, privacy masking, remote assist or PIN-based session sharing.

**Does the plan need a browser extension?** It does not. The SDK is a pure JavaScript library through which an agent sees the customer's browser activity in real time, and it needs no plugins or extensions.

**How many roles must be built?** Plan for two, customer and agent. Their integration methods differ, yet they share one JWT authentication pattern, and neither role can do without a JWT.

**Which route suits the agent side?** The agent, `role_type` 2, is the support staff member who views or assists the customer. There are two choices:

- An iframe delivered through the CDN.
- npm, which is open to the agent role only in BYOP (Bring Your Own PIN) mode.

A team that wants npm for its agents therefore has to use BYOP.

**What happens with tabs and refreshes?** The SDK keeps a session going when the customer opens new tabs. After a page refresh it recovers the session automatically within a 2-minute window, and real-time events report changes in session state.